`mcp_toolset` is the tool type that grants a Claude Managed Agents agent access to the tools of one MCP (Model Context Protocol) server. It goes in the agent's `tools` array, and its `mcp_server_name` matches the `name` of a server declared in `mcp_servers`. Access is granted per server. With Linear:

```json
{
  "mcp_servers": [
    { "type": "url", "name": "linear", "url": "https://mcp.linear.app/mcp" }
  ],
  "tools": [
    { "type": "mcp_toolset", "mcp_server_name": "linear" }
  ]
}
```

Credentials are not part of this definition; they come from a vault.